**Would switching SDK languages get me a built-in helper for the `auth.claude.com` calls in Linked billing?**

Switching wouldn't help, because no Anthropic SDK covers `auth.claude.com`. For Linked billing (Claude Platform OAuth beta), you send those requests over HTTP yourself. In Python, `httpx2` comes with the Anthropic SDK. Here `body` is the pushed authorization request's fields as a dictionary, and `state` and `code_verifier` are the values your back end generated for this approval:

```python
from urllib.parse import urlencode

import httpx2


def push(body, state, code_verifier):
    response = httpx2.post(
        "https://auth.claude.com/v1/oauth/par", json=body, timeout=10
    )
    if not response.is_success:
        raise RuntimeError(f"Request failed: {response.status_code} {response.text}")

    query = {"client_id": body["client_id"], "request_uri": response.json()["request_uri"]}
    return {
        "approval_url": f"https://auth.claude.com/oauth/authorize?{urlencode(query)}",
        "state": state,
        "code_verifier": code_verifier,
    }
```

The function raises an error on a failed response. Otherwise it returns the approval URL for the redirect, plus the `state` and `code_verifier` to store.